**Telling a single-version deletion from a full deletion of a desktop extension**

Deleting a desktop extension may remove one version or every version, and the Claude Compliance API activity feed distinguishes the two through the optional `version` field: a string names the one version removed, while null means all versions went. Whether an admin deleted the extension globally or an org owner deleted it within the organization's scope, the event in `GET /v1/compliance/activities` has the same type, `desktop_extension_deleted`.